**How to Test a Claude API Telemetry Destination**

A telemetry destination is an OpenTelemetry destination to which the Claude API exports spans for an organization. The beta Telemetry Destinations endpoints include a test call that shows how a destination answers.

**Step 1: Have a registered destination.** An organization registers one with this request:

```
POST /v1/organizations/telemetry_destinations
```

**Step 2: Send the test.** Put the destination's ID in the path:

```
POST /v1/organizations/telemetry_destinations/{destination_id}/test
```

The API sends a single span named `anthropic.test` to the destination, using the headers registered for it. The span goes out once and is not retried, and the API reports the destination's answer.

**Step 3: Read `result` instead of relying on the status code.** The test endpoint responds with 200 whether or not the destination answered with a 2xx status, so a 200 alone does not show that the destination accepted the span. The outcome is in `result`, a `BetaTelemetryDestinationTestResult`. Its type is either `success` or `failure`, and a failure carries its reason in `error`.

**Step 4: Pause before repeating.** Leave 10 seconds between tests of the same destination. A request that arrives sooner may be answered with status 429.

A test leaves the destination as it was. The configuration does not change, and neither does `state` (whether the destination is enabled or disabled) or `delivery_health` (the most recent delivery results that the API has recorded). The destination also does not need to be enabled, since a disabled destination can be tested too.